`PreToolUseHookInput`, `PostToolUseHookInput` and `UserPromptSubmitHookInput` are examples of the typed hook input structures in the Claude Agent SDK for Python. Version 0.1.3 added them, built with TypedDict, as strongly typed hook inputs. From that release, hook callbacks received fully typed input parameters, which gave developers better IDE autocomplete and type safety when writing hooks.